**Customer-controlled cloud storage in an Anthropic offering**

Data that sits in the customer's cloud infrastructure, under the customer's control and not Anthropic's, is the mechanism behind one of Anthropic's offerings, Enterprise Frontier Safeguards (EFS). Anthropic's wording is that "EFS works by storing data in cloud infrastructure controlled by the customer, not Anthropic." The offering pairs misuse-detection safeguards with zero data retention, known as ZDR.